**What can distort the multiple paid in an acquisition**

A multiple taken from a past deal may need adjusting before it is used to value another company. An analyst can ask whether the market was bullish or bearish and how active M&A was, whether the buyer was strategic or financial, and whether high synergies pushed the price up to a premium. Two further questions are whether one bidder or several competed, and how old the deal is, since relevance fades with age. Anthropic's anthropics/financial-services repository groups these as market conditions, deal structure, synergies, competitive dynamics and time value in the valuation-methodologies reference of its equity-research plugin's initiating-coverage skill.